Fresh from writing ordinary chat requests, a developer at a chess-coaching site reaches for the habit she knows: put the model name, the coach's instructions and the tool list into the call that begins each lesson.

With Claude Managed Agents, currently in beta, that is the wrong call for those values. The agent, a persisted and versioned config, owns these fields, all set through `agents.create()` (`POST /v1/agents`):

- `model`
- `system`
- `tools`
- `mcp_servers`
- `skills`

Passing `model`, `system` or `tools` as top-level fields of `sessions.create()` is a mistake. The session, which is one lesson in her case, refers to the stored agent through its `agent` field, such as `agent: "agent_abc123"`.

If one lesson for a grandmaster-level student needs different values, she overrides the agent configuration for that single session. The fields still do not move to the top level of the session call.